A florist has approved a month of posts: six for Instagram and two newsletters. Before anything gets designed, she wants to know whether every picture and line of text the layouts call for is actually on hand.

Stage 2 of the canva-creator skill, part of Anthropic's small-business plugin, is that check. Called the asset inventory, it covers only calendar rows whose `Path` is `Canva (social)`, so her two email rows skip it entirely. For each social row, the skill tells Claude to build a manifest, a list of what the Canva template needs set against what is already available. Claude then shows her the completed slot-by-slot table, with every slot resolved and every image's `asset.id` (Canva's ID for an uploaded photo) confirmed. That review is the last stop before Canva generation calls begin.